CLAFTS (Claude Drafts), the email-drafting tool that Jared Sires built at Anthropic, rests on roughly 4,300 lines of code, almost all of it written by Claude Code. It pulls context from a shared Google Drive folder and other third-party tools, and it references Anthropic's public documentation through web search. When Anthropic ships a product change, the documentation reflects it and the change is picked up on the next draft. The tool also matches Sires's writing style, according to Anthropic's June 5, 2026 article.